During code review on a hiking-trail app, someone spots a public key pasted into a constants file. It was put there to verify the tokens that arrive when hikers log in with a Claude account.

That constant should go. Signing in with Claude, a beta feature, publishes a discovery document, a configuration file that describes the login service:

```
https://identity.anthropic.com/users/.well-known/openid-configuration
```

Its `jwks_uri` field gives the location of the signing keys, `https://identity.anthropic.com/users/jwks.json`. The app should fetch the keys from there rather than hardcoding them. The same document gives the `issuer` value, `https://identity.anthropic.com/users`, including the `/users` path. Each key in the fetched set has a `kid` and an `alg`, and the header of an ID token carries the `kid` and `alg` of the key that signed it, which is how the app selects the right key.